**Q: Estimating a budget: 50 million cached tokens read per month on Claude Sonnet 5.5. I have $10 written down. Right?**

That figure uses the old rate. On October 7, 2026, a prompt cache read on Claude Sonnet 5.5 went from $0.20 to $0.10 USD per million tokens, or from 0.1x to 0.05x of the base input price. At the lower rate, 50 million tokens of cache reads cost $5 USD.

Leave the rest of your estimate alone, because cache writes and all other prices were unchanged. Don't copy the number to other rows either: the price of a cache read differs by model, and $0.10 per million tokens describes Claude Sonnet 5.5.